**Building a tool where users upload photos of whiteboards and get notes back. Does Claude Fable 5.1 fit? Also, how current is it?**

It fits. Claude Fable 5.1 accepts both text and images as input and responds in text, so a whiteboard photo can go in and written notes can come out. It won't return an image, because text is its only output type.

On recency, two dates describe Claude Fable 5.1, and both are June 2026. One is the training data cutoff. The other is the reliable knowledge cutoff, meaning the date through which the model's knowledge is most extensive and reliable. Plan around June 2026 when you think about what the model already knows.